**Overlap rules for Claude Tag Bundle repository lists?**

*Short version, please. I'm writing client-side validation.*

Update Bundle Repositories in the Claude Tag API (beta, Claude Enterprise organizations only) enforces three. First, the write access list (`repositories`) can't contain both `owner/*` and a repository of the same owner, so this body is refused:

```json
{"repositories": ["acme/*", "acme/web"]}
```

Second, the read-only list (`read_only_repositories`) can't name a repository that the write access list in the same request covers. Third, when you send only one list, an added entry (one that a current read doesn't return in that list) can't cover a repository the Bundle holds in the other list. Moving a repository between lists therefore requires sending both lists.